Amara, an engineering manager, wants to know what happens when a colleague asks Claude to audit the team's project instructions, and what she will get back. The claude-md-improver skill of the CLAUDE.md Management plugin defines a six-step assessment for a CLAUDE.md file:

1. Read the file completely.
2. Cross-reference it with the actual codebase.
3. Score each criterion.
4. Calculate the total and assign a grade.
5. List the specific issues found.
6. Propose concrete improvements.

The criteria in step three are the six of the skill's rubric, from Commands/Workflows to Actionability. So Amara should expect a grade together with named problems and suggested fixes, and the grade follows a check against the real code.